**Code Review: An Eval Harness Adapted from the Claude Cookbook's Claims Adjuster**

A developer adapted the Python harness from the Claude Cookbook's "Cost Optimization on the Claude API" notebook, whose agent adjusts claims for the fictional Acme Insurance. The submitted excerpt follows.

```python
with open("assets/claims.csv") as f:
    CLAIMS = {r["id"]: r for r in csv.DictReader(f)}

VERDICTS = {"approve_claim", "deny_claim", "route_to_supervisor"}

rows = [("optimized", optimized_trials), ("baseline", baseline_trials)]
display(results_table(rows))
```

**Comment 1, data loading.** Reading synthetic rows with `csv.DictReader` matches the notebook, which mocks a production backend this way and needs no real infrastructure. The agent's environment context spans four files in `assets/`, however. Add `repair_parts.csv`, `damage_photos.csv` and `prior_claims.csv`.

**Comment 2, verdicts.** This agent has eight investigation actions called via tools, such as fetching the claim, policy, fraud score, repair estimate and photos. It also has four terminal verdicts that the loop watches for, and this set lists three. `refer_to_siu` is missing.

**Comment 3, row order.** The notebook's `results_table()` helper takes `(label, trials)` rows and treats the first row as the cost baseline, whatever its label says. Every later row shows `cost / base - 1` as a percentage. As written, the "baseline" row is measured against the optimized run, so a saving would display as an increase.

**Comment 4, trial shape.** Confirm that each trial dict has `correct`, `n`, `per_task` and `turns`. The helper averages pass rate, cost per task and request count across a configuration's trials.

Corrected lines:

```python
VERDICTS = {"approve_claim", "deny_claim", "route_to_supervisor", "refer_to_siu"}
rows = [("baseline", baseline_trials), ("optimized", optimized_trials)]
```